**I've written a few Claude Code plugins and now want one to enforce policies on operations. Does plugin-dev steer you toward scripted hooks or something model-driven?**

The hook-development skill in Anthropic's plugin-dev toolkit recommends prompt-based hooks, in which an LLM makes the decision. It also covers command hooks, which are for deterministic validation. The skill is meant for creating event-driven automation, validating operations or enforcing policies in a Claude Code plugin, so it fits your case. Its other topics are hook output formats and JSON schemas, security best practices and input validation, and the use of `${CLAUDE_PLUGIN_ROOT}` for portable paths.